**Our IT group labels documents with Microsoft Purview. Does any Claude plan work with those labels?**

Claude Enterprise does. Anthropic has announced that Claude Enterprise supports Microsoft Purview sensitivity labels, which the announcement also refers to by the abbreviation MIP. If your colleagues ask about "MIP" support in Claude, they are asking about these same Purview sensitivity labels. The announcement names Claude Enterprise specifically, and Anthropic lists it among its security and compliance resources under the title "Claude Enterprise supports Microsoft Purview sensitivity labels (MIP)."